**Conveying strategic positioning in one paragraph**

A banker should grasp a company's strategic positioning immediately from the descriptive paragraph of a deal profile. To that end, Claude is instructed to write 4-6 confident, specific sentences of pitchbook prose in place of the S&P Capital IQ (CIQ) description that the data tools return. Four things go in: whether revenue is recurring or transactional and subscription or license; the customer base at scale, as in "serves 80% of Fortune 500 banks"; named competitive moats; and growth vectors relevant to a buyer or seller. S&P Global's tear-sheet skill calls this paragraph the Business Overview of its IB/M&A tear sheet.